The `ant` CLI worker for self-hosted Claude Managed Agents sandboxes (beta) supports always-on polling and sandbox per session, where each claimed session gets a fresh sandbox. It does not support webhook-triggered operation or custom tools. The SDK workers in Python, TypeScript, and Go support all four of these capabilities.